# Retired habits in Claude Code

Several pieces of once-sound Claude Code advice were workarounds for things older Claude models could not do reliably. With current models they can be dropped, though each leaves something worth keeping.

The first habit is aggressive management of the context window. Claude Code now compacts a conversation automatically, near 400K tokens on most current models, so running out is rare. What survives is `/clear`, which starts over. Using it between tasks keeps the context focused, and that yields better answers at lower cost.

Subagents, to which Claude can delegate independent work, were often recommended as a way to protect context. That reason has mostly gone. They remain valuable for parallel work, for keeping noisy output out of your way and for independent review, and each of those uses costs extra tokens. Passing the same task to a subagent does not improve the answer. A fresh reviewer helps for another reason: it hasn't seen your reasoning.

Prompt wording has changed as well. IMPORTANT and ALL CAPS mostly lead current models to over-apply a rule that they would follow if stated plainly. Inflexible rules should become hooks or deny rules, and a line lost in a long file signals that the file needs cutting. Phrases such as `think hard`, `think harder` and `be thorough` are ordinary text. They nudge Claude within its effort setting without raising it, because effort is the actual control. The exception is `ultrathink`, which requests deeper reasoning for one turn and leaves the effort setting unchanged.

Finally, `CLAUDE.md` has no need to describe architecture or file layout. Claude learns those by reading the repo, so the file is for facts found nowhere in it.